**`batches.retrieve()` and `batches.results()` in Python**

`client.messages.batches.retrieve()` takes a Message Batch's ID and returns the batch with its current `processing_status`. `client.messages.batches.results()` takes the same ID and provides the results once that status is `ended`. Together they let a Python SDK app wait for a batch of Claude API requests and read the output. Results can come in any order, so each is stored under its `custom_id`, the ID you chose for the request. Here `batch` came from `client.messages.batches.create()`:

```python
import time

while True:
    batch = client.messages.batches.retrieve(batch.id)
    if batch.processing_status == "ended":
        break
    time.sleep(60)

results = {}
for result in client.messages.batches.results(batch.id):
    results[result.custom_id] = result.result
```